During review of a subtitle-cleanup tool for a film festival, the reviewer flags one edit. The author had upgraded the Anthropic Python SDK from 0.x to 1.x with a coding agent that followed the claude-api skill. The reviewer had GitHub open, and the instructions there for that change read differently. Which version should be merged?

Two documents are in play. The skill bundles `{lang}/claude-api/sdk-upgrade.md`, where `{lang}` stands for the language; it is the executable form of an SDK upgrade guide. The SDK repository holds the authoritative change list, which for Python is:

```
https://github.com/anthropics/anthropic-sdk-python/blob/main/MIGRATION.md
```

Whenever the two disagree, the repository's guide wins. The author therefore redoes the flagged edit to match `MIGRATION.md`. The rule applies to points of conflict; where both documents say the same thing, the agent's edits can stay.